**Advisor pattern on long coding tasks: any measured win, and under what setup?**

Yes, 23 points on DeepSWE. That benchmark is Datacurve's 2026 set of 113 original, long-horizon engineering tasks across five languages, checked by program-based verifiers. In Anthropic's runs, the executor (the model doing the work) was Claude Sonnet 5 at low effort, and with an advisor (a second model it could consult) it scored 23 points above the same executor alone. The pairings ran twice each on August 7, 2026, with advisor tokens metered per request. Note how consultations were wired: they went through a client-side advisor loop rather than the Claude Platform advisor tool, with identical accounting.